To tell whether a call falls under the data-handling terms of Claude Managed Agents, a developer can look at its path. The terms for this beta product are ineligibility for zero data retention (ZDR), except for self-hosted Managed Agents under Legacy ZDR, and ineligibility for HIPAA across all sub-features. Three endpoints are named as applicable: `/v1/environments`, `/v1/agents` and `/v1/sessions`.